An energy utility is connecting Claude to its outage-reporting tools. To work with the company's forward proxy, an engineer built his own container images, and now he needs the deployment to run them.

The Helm chart for an MCP tunnel in Claude Enterprise accepts a `repository` and a `digest` for each image. The `tunnel-gateway` image, which is the tunnel's proxy, is set under `gateway.image`. The `tunnel-client` image is set under `tunnel.client.image`. He reuses the `gateway` and `tunnel` keys already in `values.yaml` and fills in his own values:

```yaml
gateway:
  image:
    repository: <gateway-repository>
    digest: <gateway-digest>
tunnel:
  client:
    image:
      repository: <client-repository>
      digest: <client-digest>
```

He also lists a pull Secret under `imagePullSecrets` and creates that Secret ahead of deploying. When he renders the chart, he confirms that the images carry his digests.